Resigning from a job that felt too uncomfortable to quit in person is one task a customer handed to an AI agent. Japanese seafood industry CEOs turned to the same product for analyzing domestic demand and sourcing leads. In New York, a real estate analyst cut investor pitch decks from weeks of multi-person research to hours and began taking contracts from larger firms. Anthropic's customer story lists these three as unplanned uses that people came up with for Genspark, the AI workspace.